**Minimum PHP SDK version for the non-beta Files API?**

Version 0.43.0. The Claude Files API lets you upload a file once and reference it by ID in messages, and it is out of beta. Calling it through `$client->files` with no beta header requires the Anthropic PHP SDK at 0.43.0 or later.

Check which release your project has installed before you write calls such as `$client->files->upload()` or move older code off the `files-api-2025-04-14` header. If the installed release is below 0.43.0, upgrade the SDK first and then switch to the header-free calls.